Linked billing, a Claude Platform OAuth (beta) feature for customer-paid Claude usage, links a customer in this order:

1. A user at the customer's company clicks "Link your Claude organization" in the product.
2. The product's back end redirects the browser to `auth.claude.com`.
3. The person signs in and approves the app, which takes the Admin or Billing role in the customer's organization.
4. The browser comes back and delivers a one-time code to the back end.
5. The back end exchanges the code for the connection ID and OAuth tokens.

The connection is the tie between the customer's Claude organization and the app.